# From raw results to a coherent answer: the synthesis workflow

Enterprise search returns fragments from several tools, such as a chat message, an email and a design document that all concern one decision. The knowledge-synthesis skill, part of the enterprise-search plugin in Anthropic's knowledge-work-plugins repository on GitHub, gives Claude a six-step workflow for this material. The input is the raw results from all sources, and the output is a coherent answer with sources. In order, the steps are Deduplicate, Cluster, Rank, Assess confidence, Synthesize and Format.

The first three steps organize what was found. Deduplication merges the same information when it appears in different sources. Clustering then groups related results by theme or topic. Ranking orders both the clusters and the items by their relevance to the query.

The last three steps produce the answer. Step 4 assesses confidence, which the skill writes as "freshness × authority × agreement". Freshness is how recent a result is, authority reflects the type of source it came from, and agreement concerns whether sources say the same thing. Step 5 is the writing itself: Claude is to produce a narrative answer with attribution. Step 6 chooses the level of detail that is appropriate for the result count.

That final step connects to the skill's summarization strategies, which scale with the number of results. The skill names three tiers: small result sets of 1-5 results, medium result sets of 5-15 results, and large result sets of 15+ results.